# Choosing a labeling method on Claude Sonnet 5.6: schema or enum tool

A classifier on Claude Sonnet 4.5, Sonnet 4, or Haiku 4.5 may have fixed its output format with a prefill, meaning a developer-written final assistant turn. Claude Sonnet 5.6 doesn't accept prefills on the Messages API, and classification has two replacements.

**Option A: structured outputs.** A JSON schema describes the reply. This is the general substitute for a format prefill, and it comes with updates to schema keywords and response handling.

**Option B: a tool with enum fields.** The permitted labels become enum values in a tool's schema. The call can't be forced on Claude Sonnet 5.6, so the setup has several parts:

- Send `tool_choice: {"type": "auto"}`.
- State in the prompt when the tool should be used.
- For strict tool use, mark the tool `strict: true` and put `additionalProperties: false` on each object in its schema, staying inside the supported subset of JSON Schema.
- Write code for the case where Claude Sonnet 5.6 answers without calling the tool.

If the classifier shares a request with other tools, add `strict: true` selectively. It is meant for tools that need it, and the MCP, computer use, and browser use toolsets don't accept it.

**A rule for both options.** Suppose each label is accompanied by a product name taken from the message, and some messages name no product. With a required value missing from the input, Claude Sonnet 5.6 can fabricate one or miss the schema. Give that field an `anyOf` with a `{"type": "null"}` branch; a prompt instruction to return `null` doesn't suffice.

**When neither applies.** A prefill whose only purpose was to suppress preambles needs no schema. Ask for a direct answer in the system prompt.